**Worked example: service packages or widget bundles?**

An owner using Anthropic's Small Business plugin wants to know which product to promote. The figures below come from the examples in the plugin's content-strategy skill.

**Step 1: Settle the metric.** The skill tells Claude not to assume that "top seller" means highest revenue. Revenue, margin, velocity, customer lifetime value and retention are all ways to measure what's selling, and the wrong pick favors products that look good once without producing repeat customers. Claude is to ask, "How do you measure success? Revenue? Profit? Customer lifetime value? Repeat purchases?" and rank by the answer, or combine several metrics for balance.

**Step 2: Apply margins.** Service packages sold USD 500 in total and widget bundles sold USD 2000. On revenue alone the verdict is "Push widgets," which the skill marks as the bad answer. It has Claude ask which product brings in the most profit per unit. With illustrative margins:

- Service packages: 70% margin × USD 500 = USD 350 profit
- Widget bundles: 20% margin × USD 2000 = USD 400 profit

A revenue gap of USD 1500 shrinks to a profit gap of USD 50. The skill's general warning is that a low-volume, high-margin service such as consulting might earn less total revenue than a cheap commodity product and still be far more profitable, and that obsessing over volume winners puts busy-work ahead of profit.

**Step 3: Check stock.** Suppose widget sales are strong but inventory is down to 5 units. Pushing hard could cause stockouts and frustrated customers, so the skill has Claude raise a flag: "Before pushing, confirm inventory. Consider promoting a similar alternative or pausing until restock."